A lawyer who handles shipping disputes reads through a list of practice categories and finds that none describes his work. The `/cold-start-interview` skill of the litigation-legal plugin (GitHub repository anthropics/claude-for-legal) plans for this. It names maritime practice as one that may not fit, along with international arbitration, public international law, amicus-only work, academic consulting, pro bono panels, tribal court and military justice.

In such cases the skill tells Claude to invite a description in the user's own words: what he does, for whom, in which jurisdictions and forums, and what the work looks like. Claude is to build the practice profile from that, skip or adapt questions that don't apply, and flag which template fields were filled, adapted or left empty. The skill's reasoning: "A profile built from a forced fit is worse than a sparse profile built from what's actually true."